**`session.status_idle` as the closing event of a simple turn**

`session.status_idle` ends a simple turn in the event stream of Claude Managed Agents (beta `managed-agents-2026-04-01`). The turn begins with `session.status_running`, and the agent's `agent.message` output comes between those two status events. The idle event's data includes a `stop_reason` object:

```
event: session.status_idle
data: {"type":"session.status_idle","id":"sevt_...","stop_reason":{"type":"end_turn"},"processed_at":"..."}
```

`end_turn` differs from `requires_action`, on which the agent is not finished and the session waits on the client.